# Questions and answers: how the Go SDK runs tool calls

The Anthropic Go SDK has two things called a tool runner. `client.Beta.Messages.NewToolRunner` drives a conversation loop with Claude, and `client.Beta.Sessions.Events.NewToolRunner` serves a self-hosted managed-agents session.

**Can one tool definition serve both?**
Yes. Managed-agents sessions accept the same `anthropic.BetaTool` shape.

**What does the session runner actually do?**
Created with `client.Beta.Sessions.Events.NewToolRunner(ctx, sessionID, anthropic.SessionToolRunnerOptions{...})`, it finds each call the session is waiting on, runs the tool that matches, posts the result and yields the call so that you can observe it. Pair it with `defer runner.Close()`. Heartbeats for the work item are outside its job and come from the environment worker.

**Do several calls run at the same time?**
The defaults differ. In the Messages runner, multiple tool calls in a single message from Claude execute in parallel through an `errgroup`, with context cancellation handled and results returned in the correct order. In the self-hosted managed-agents helpers, calls execute one at a time unless you pass a higher `MaxConcurrentCalls`.

**What does raising `MaxConcurrentCalls` change?**
Calls belonging to different session threads run concurrently, and a negative value means no limit. From then on, your tools must be safe under concurrent calls.

**Why should a session tool watch its context?**
A call can be cancelled by an interrupt or by the 325 s limit, so the tool needs to honor `ctx`.

**How should a handler in the Messages runner report a failure?**
It returns an ordinary Go error:

```go
if input.City == "" {
	return anthropic.BetaToolResultBlockParamContentUnion{}, errors.New("city is required")
}
```

The runner converts it automatically. Claude receives the text "city is required" as a tool result marked `is_error: true`, which gives it the chance to recover or to take a different approach.